Day-to-day comfort with Claude Code, plus permission to change a Git repository and a CI pipeline, is what someone should have before running the plays in Claude Academy's "The AI-native SDLC playbook" (SDLC stands for software development lifecycle). Requirements also vary by play, and several plays list no prerequisites at all. The place to check what a given play needs is its "Getting started" heading.